A backend developer at a food delivery service keeps seeing a pattern: code passes review and automated checks that only read the files, yet bugs appear once the service is actually handling requests. She wants testing that exercises the application while it runs.

Chainguard's Mythos harness, sold through Claude Marketplace, is built for this case. It tests a running copy of the application instead of just static code, meaning the source files examined without being executed. Chainguard says this surfaces logic flaws, injection, and resource exhaustion "that only show up in context." Chainguard heads this feature "Built for the bugs that live at runtime." For her service, Mythos would hunt in a live build of the delivery application, where the behavior that file-reading checks miss can be observed.